When one member of a Claude Enterprise organization needs an individual spend limit, an admin can set a per-user override for that person, and the override can also be cleared. Requests to increase a spend limit can be answered with an approval or a denial. Admins carry out each of these actions through the Claude Enterprise Admin API.